A site reliability engineer is writing alerts for a service that ingests live Zoom meeting data. She asks how long a stalled worker can stay silent before Zoom drops its sockets.

For Zoom RTMS, the answer differs slightly by connection. The RTMS connection architecture guide in the partner-built Zoom plugin (anthropics/knowledge-work-plugins) gives a heartbeat timeout of about 60 seconds without a heartbeat response on the signaling connection, which handles authentication and session control, and about 65 seconds on the media connection, which carries audio, video and transcript data. Both figures are approximate. A heartbeat here means the server's Keep Alive Request, `msg_type: 12`, which the client answers with `msg_type: 13` carrying the received timestamp. The guide says to respond immediately, and that failing to respond closes the connection, so her workers should reply on arrival on both sockets.